# The Remote Control dropdown and Folders list

The Remote Control dropdown and the **Folders** list, both under **Settings > Code** in Claude Desktop, prepare a Mac for testing an iOS app from Projects. Set the dropdown to either **Continue and start new sessions** or **Only start new sessions**, which turns on Remote Control so Claude can work on the Mac instead of in the cloud. Adding the app's folder to **Folders** lets Claude edit files and run commands in it. The setup serves the iOS Simulator pane (public beta, macOS) and needs Claude Desktop v19.28495.0 or later, plus organization-level Remote Control on Team and Enterprise plans.